For Zoom Phone SMS information across all sub accounts, Zoom's classic OAuth scopes offer one whose description promises viewing and managing but whose associated APIs only retrieve data. Those four are Get SMS session details, Get SMS by message ID, Get account's SMS sessions, and Get user's SMS sessions, and the Post SMS message API is absent from its list. In the `classic-scopes.md` file of the Zoom plugin, found in Anthropic's knowledge-work-plugins repository, that scope is named `phone_sms:master`.